Migrating from the hosted Claude Managed Agents service to your own server means recreating resources rather than copying them. Agents, skills, vault credentials, and memory stores each have to be created again, and the IDs stored in your client need updating afterward. Past sessions can't come along either. There is no import from the hosted service into the separate, initially empty database of a self-hosted Claude Managed Agents server.